# Incident review: a repository sync that kept retrying

**System.** A scheduled job adds repositories to a Claude Tag Bundle through the Claude Tag API, a beta available only to Claude Enterprise organizations. A Bundle has repositories, plugins, credentials and domain entries.

**What happened.** The job added repositories from a second GitHub organization and received `503`. It resent the same request in an unbounded loop, and every attempt failed the same way.

**What the job got wrong**

1. It assumed that nothing had been saved. A `503` on repositories means that GitHub failed or refused Claude's requests, or that Anthropic couldn't complete a check. Part or all of the change might have been stored anyway.
2. It resent without looking. After a `503` on a Bundle's repositories or plugins, the list should be read again, and a retry with exponential backoff follows only when the change is still needed.
3. It had no retry limit, although some causes of this status last.

**Investigation.** The on-call engineer stopped the loop and checked the two known causes of a `503` that doesn't clear. First, she asked the Anthropic account team whether the organization stores data outside the US. Such an organization gets `503` every time it adds a repository or plugin, or adds or updates a credential or domain entry. The answer was no.

Next she checked whether any GitHub organization in the Bundle blocked Claude's GitHub App. The newly added one had an IP allowlist that did. Had neither cause applied, the next step would have been to contact support.

**Changes made.** The job now rereads the repository list after each `503`, lengthens its wait between attempts, and alerts a person once it reaches its retry limit.